**A made-up field in the scoring rules**

Drafted grading criteria for a Claude-powered coding helper include a line saying that a certain API returns a particular field. The line sounds authoritative, yet it was generated, and generated text can contain hallucinations whether it is an answer or a rule for judging answers. The claim can be settled by looking at the API's documentation or the code. Doing so before the line is baked into the eval's grader is the verification step for checkable rubric criteria.